The same Claude Code plugin install can print two different success messages. Someone watching in a terminal sees a line that begins `Installed plugin:`. If either stdout or stderr isn't a terminal, the line begins `Successfully installed plugin:` instead. This applies to success lines from `claude plugin` commands in general: the terminal version drops the word `Successfully`, and the non-terminal version keeps it. Anyone matching on that text needs to account for both.